**An unfiltered listing undercounts a project's sessions**

Listing all remote sessions of a Claude Enterprise organization through the Claude Compliance API skips two kinds that belong to new-projects-experience projects. The first kind began before the API's coverage of such projects started for that organization. The second kind is a run of the project's Claude Code scheduled task that got a session to itself. To pick up the pre-coverage sessions, repeat the request with the `project_ids[]` filter. Even then the result isn't guaranteed complete, since sessions started before November 13, 2026 can be missing whether you filter or not.